Tribe AI is a software company that builds AI products and agents for large enterprises. Anthropic's customer case study on the company lists it as a startup located in North America and says its customers include some of the world's largest companies. Those customers operate in regulated industries such as financial services, healthcare, legal and insurance.